A team that wants its oncall work in Slack handled by @Claude needs several things covered: incident channels that open already knowing the team's context, real alerts separated from noise, investigation and fixes where a fix is possible, reported customer problems followed until they close, and a rotation handoff that runs without being prompted. After a single setup per team, these jobs are done by claude-tag-oncall, the set of oncall skills for Claude Tag published in the anthropics/claude-tag-plugins repository on GitHub.